**Fixed sampling values for Claude 4.7 and later and Mythos Preview**

`temperature` has one permitted value, 1, on Claude 4.7 and later models and Claude Mythos Preview when the Claude API version is `2023-06-01`. `top_p` also has one, 0.99, and `top_k` has none. Anything else returns a 400 error. The description of `top_p` allows 0.99 or more, but Claude 4.7 and later models still reject a `top_p` of 1.